**How to keep Claude Haiku 4.5 identifiers in a single Python lookup table**

An application that reaches Claude Haiku 4.5 by more than one route needs a different identifier for each route. Storing them together keeps the strings out of the calling code.

```python
HAIKU_4_5_IDS = {
    "claude_api_pinned": "claude-haiku-4-5-20251001",
    "claude_api_alias": "claude-haiku-4-5",
    "bedrock": "anthropic.claude-haiku-4-5",
    "bedrock_runtime": "global.anthropic.claude-haiku-4-5-20251001-v1:0",
}
```

The keys are arbitrary labels, while the values must be copied exactly.

1. **Add the two Claude API entries.** The dated string names a pinned snapshot, meaning one fixed version of the model. The short string is a convenience alias, and the Claude API resolves it to that same snapshot, `claude-haiku-4-5-20251001`.
2. **Give Amazon Bedrock two entries.** Claude Haiku 4.5 is offered on Bedrock's `bedrock-runtime` endpoint, which is where the InvokeModel and Converse APIs live. That endpoint uses Bedrock-style model IDs, so code calling either API should select the `bedrock_runtime` value. The shorter `anthropic.claude-haiku-4-5` is the Amazon Bedrock ID listed apart from that endpoint.
3. **Choose the key by endpoint as well as by cloud.** Knowing that a service runs on Bedrock does not settle which of the two strings it needs.
4. **Leave two links for maintainers.** Calling Claude through `bedrock-runtime` is documented at https://platform.claude.com/docs/en/build-with-claude/claude-on-amazon-bedrock-legacy. The workings of model IDs, aliases and pinned snapshots are explained on the Model IDs and versioning page, https://platform.claude.com/docs/en/about-claude/models/model-ids-and-versions.